A real-estate photo-tagging agent works through batches that last for hours. At noon the developer cuts its permitted addresses from six to two, marks the ticket done and lets the morning's batches carry on.

Those batches may still reach all six. In Claude Managed Agents (beta), the environment holds the network limits, such as the `allowed_hosts` list under `limited` networking, and a session is one run of the agent in that environment. A session that was already running when the environment was tightened can keep the old limits until it ends.

The change therefore takes two more steps. Stop the sessions that were running before noon, and start new sessions for the remaining photos. The ticket can be closed once no session from before the change is still running.